An agent that migrates a legacy codebase file by file runs for hours. Its developer sees two problems: answers get worse late in the task, and eventually the history threatens to outgrow the context window.

Both symptoms point to compaction, a beta capability of the Claude API in which Claude summarizes the older turns of a conversation on the server and the summary takes their place. Compaction keeps a long conversation or agent task inside the context window. It also keeps the active context small, and that matters even while the history still fits, because response quality degrades as a conversation grows.

To add it, the developer starts with compaction on demand, which uses the `compact-2026-09-04` beta header and the top-level `compaction` parameter. The migration agent requests a summary, then sends the returned block first in `messages`, in place of the messages it summarizes.